Claude Opus 5.6 uses code as its medium for three kinds of output: 3D scenes, simulations, and animated explainers. It builds each of them by writing a program. A further ability concerns physical parts, where the model can reason about the way they fit together and the way they work together. Both belong to the new capabilities of this model version.